"Do I need someone to vouch for me before I can listen in?" Tomás, a freelance integration consultant, has opinions on how the Model Context Protocol (MCP) should evolve, but he has been waiting for an invitation to the calls where it is discussed. He can stop waiting. Protocol work on MCP is organized in working groups and interest groups, and their meetings are open to anyone. No invitation or role is needed to attend a meeting or to speak at one, and the same is true of commenting on a pull request or opening an issue. Tomás finds the meetings on the calendar at meet.modelcontextprotocol.io and picks the group that covers his area. Before he attends, he reads the project's Antitrust Policy, which attendees are asked to read first.